Kenji, a translator, has already assigned Caps Lock a job in another app on his Mac. He would like to speak his questions to Claude while both hands are on a printed manuscript, but he isn't willing to give up that key.

Caps Lock is only one option. Claude Desktop on Mac offers voice dictation (macOS 14 or later) as part of quick entry, its feature for reaching Claude from any app, and the voice shortcut that starts dictation has three settings: Caps Lock, a custom keyboard shortcut, or disabled. Kenji opens Claude Desktop, goes to **Settings > Desktop app** (in the older Settings layout, **Settings > System**, under **This computer**) and clicks the dropdown next to **Voice shortcut**. Setting a custom keyboard shortcut resolves his conflict and keeps dictation. Someone who never dictates could disable the shortcut there instead.